A market-research report generator sends its Claude API requests with Resumable Messages, turning on `resumption`. The developer wants to retry refused reports on a second model without paying to cache the source material again, but every refusal shows `null` in `fallback_credit_token`.

That is expected. Fallback credit is the beta feature (header `fallback-credit-2026-07-01`) in which a refusal supplies a token that lowers the price of a retry on another model. A request with `resumption` turned on can't send `fallback_credit_token`, and its refusals return `null` for that field and for `fallback_has_prefill_claim`.

The saving is still available. With Resumable Messages, retry on another model using the resumption token, which grants the same credit. The developer needs no fallback credit token for these requests.